**I administer IAM for a team that wants API keys for Claude Platform on AWS. How does the policy differ from the one for our roles that sign requests?**

It has one extra action. Principals that use API keys need the same IAM permissions as principals that sign requests with SigV4 (AWS Signature Version 4), and you must also grant `aws-external-anthropic:CallWithBearerToken` to those allowed to use API key authentication. To call the API with a key, a principal needs:

- `aws-external-anthropic:CreateInference` on the workspace
- `sts:GetWebIdentityToken`
- `sts:TagGetWebIdentityToken`
- `aws-external-anthropic:CallWithBearerToken`

The two STS actions are required under both authentication methods, so keep them in the policy for key users.